Putting a user into an embedded meeting with the Zoom Meeting SDK for Web's Component View means supplying the SDK key, a signature from an authentication backend, the meeting number and a user name. The Zoom plugin in Anthropic's knowledge-work-plugins repository passes these four values as `sdkKey`, `signature`, `meetingNumber` and `userName` to `await client.join(...)`. Taking the user back out is a single call, `client.leaveMeeting()`.

```javascript
// Join
await client.join({
  sdkKey: SDK_KEY,
  signature: signature,
  meetingNumber: meetingNumber,
  userName: 'User',
});

// Leave
client.leaveMeeting();
```